**Custom `systemPrompt` string**

A custom `systemPrompt` string (`system_prompt` in Python) gives a Claude Agent SDK application complete control over the system prompt. The trade-off concerns the `claude_code` preset, the prompt the Claude Code CLI uses: its tool guidance is lost unless your string includes it, and its built-in safety instructions must be added by you. In TypeScript the option takes your text directly:

```typescript
import { query } from "@anthropic-ai/claude-agent-sdk";

for await (const message of query({
  prompt: "Review this authentication module",
  options: {
    systemPrompt: "<your full prompt, including tool guidance and safety instructions>"
  }
})) {
  if (message.type === "result") console.log(message.subtype);
}
```